**Why doesn't my Claude Code mod's pane appear when a `turn.start` hook opens it?**

*The same `$.ui.open` call works from my slash command. From `turn.start`, nothing shows on my laptop.*

Claude Code treats the two cases differently, so that a pane nobody asked for can't take over a small screen. A pane opened by a user action, such as running a command or pressing a button, appears at any terminal width. When your mod opens one by itself, from a timer or a `turn.start` hook for example, the terminal has to be at least 144 columns wide.

The threshold drops to 110 columns after the user has opened that pane once themselves. Your terminal is most likely narrower than the limit that applies. The waiting pane appears once you widen the terminal or open it yourself.